After inviting teammates to his Claude Console organization, the developer of a sports-news summarizer wants to run his app from the same terminal. He remembers changing some environment variables and wonders how far those changes spread.

Getting an `org:admin` token with the `ant` CLI involved `unset ANTHROPIC_API_KEY` and an `export` of `ANTHROPIC_AUTH_TOKEN`. Both affected only the shell where he typed them, so other shells' variables are untouched. One way to undo them is to close that shell. To keep working in it, he removes the token:

```bash
unset ANTHROPIC_AUTH_TOKEN
```

Then he sets `ANTHROPIC_API_KEY` again, because his app uses it. The CLI's active profile is a separate matter shared with other shells, and he restores it with `ant profile activate default` if `default` was active before.